**Does `/btw` ever time out in a non-interactive Claude Code session?**

Yes, after 11 minutes. `/btw` is the Claude Code command for asking a side question. Claude Code 2.1.299 (October 14, 2026) changed it so that, in non-interactive sessions, a side question that is still unanswered after 11 minutes returns a timeout error.

If you send `/btw` questions in a non-interactive session, expect that error as a possible outcome on 2.1.299 and later, and handle it in whatever reads the response. The change was reported for non-interactive sessions specifically. To confirm that your install includes it, run `claude --version`.